Halfway through tidying a thesis data pipeline, a graduate student named Amara sends a prompt in her terminal and gets a refusal to continue instead of an answer. It is one of these two Claude Code errors:

```text
OAuth token revoked · Please run /login
Please run /login · API Error: 401 OAuth access token has expired ...
```

Both mean that her saved login, the sign-in that Claude Code stores for her, is no longer valid. The fix is to type `/login` at the Claude Code prompt and sign in again.

One exception matters. The same messages appear for someone who authenticates with a long-lived token in the `CLAUDE_CODE_OAUTH_TOKEN` environment variable, when that token expires or is revoked. In that case Amara would generate a fresh token with `claude setup-token` and restart with it, or unset the variable and run `/login`.